**Q: Which beta header does Linked billing use, and when can I skip it?**

The header value is `user-profiles-billing-2026-10-01`. Linked billing is the beta Claude Platform OAuth feature in which you choose, on each Claude API request, whether your organization or a linked customer pays. What decides the need for the header is one field, `billing_policy`:

- A request that sends `billing_policy` needs the beta header.
- A request without `billing_policy` doesn't need it.

The rule depends on whether the field is present, so a request that sends `billing_policy` needs the header even when your organization is the one paying. Calls from your back end that leave the field out can also leave the header out.